**Q: Why does srt's Windows profile grant treat `.cargo` and `Programs\nodejs` differently from other tool folders?**

Anthropic Sandbox Runtime on Windows (alpha) normally grants read access to a listed profile directory whole, with one inheriting entry, so whatever a tool installs there later is readable at once. The exception is a directory that an excluded path could lie beneath. Such a directory can be listed and passed through, and its children are granted one by one. This covers `.cargo`, `.config\git`, `.gradle`, every child of `%LOCALAPPDATA%` and of `%LOCALAPPDATA%\Microsoft`, and every application directory directly under `%LOCALAPPDATA%\Programs` and `%LOCALAPPDATA%\Microsoft\WinGet\Packages`, where an application may keep an embedded browser profile. `Programs\nodejs`, VS Code, `pnpm` and Volta fall into this group.